Priya runs operations at a small logistics firm. She has used Claude for quick questions but has never handed it a whole job, and she has one free hour on Friday to learn how. Anthropic's on-demand webinar "Cowork Workshop: Foundations" fits that hour. It is a hands-on introduction from Anthropic's Cowork team to Cowork, the mode of Claude for delegating multi-step work.

In one hour, the workshop goes from setup to a finished deliverable, shows how to teach Claude the way a team works, and walks through the tools that let Cowork gather context from existing tools, the browser, and documents. The featured speakers are Amelia Pedone from Customer Success and Matt Piccolella from Product, both at Anthropic. Because the webinar is on demand, Priya can watch it when her Friday slot opens.